Ribosome stalling is the practical example of basic science in the Optimization Function Selection skill of Anthropic's bio-research plugin. The skill scores it HIGH on the X-axis, generality, because translation is universal. On the Y-axis, learning, it gives MEDIUM, since the work concerns the mechanism of one quality control system. Its assessment is that a high score on generality alone amounts to substantial impact, and the framing it suggests is "Updates our understanding of translation quality control".